**Q: I'm sketching a small app that shows desk bookings from Zoom, and I'd like to know what I can read with the basic workspace permission. What's included?**

The scope you mean is `workspace:read`, described as "View workspace reservation information". The classic OAuth scopes reference in the partner-built Zoom plugin for Claude (anthropics/knowledge-work-plugins repository) associates it with seven APIs:

- List workspaces
- Get a workspace's reservations
- Get a workspace reservation by reservationId
- Get a desk assignment
- Get a location's hot desk usage
- List workspace additional information with time range
- Get a workspace location floor map